In a wine-cellar tracker, the first login renewal always succeeds and the second always fails. The code saves the renewal credential once, at login, and sends that same value every time.

Refresh tokens for signing in with Claude, a Beta Service, don't survive a refresh. Each response carries a new `refresh_token` that replaces the old one, and the old one stops working with no grace period. The tracker has to overwrite its stored value with the one from every refresh response.

Resending the stale value is also risky. Once a response has replaced a refresh token, sending the old one again might end the newest tokens as well. For the same reason, the app should send one refresh at a time, waiting for the response and saving the new token before it starts another.